A factory's maintenance-log agent still runs on Claude Opus 4.1 through a platform that serves it. The engineer, Bruno, wants it to reason after each machine-history lookup, and a colleague suggests switching on adaptive thinking.

That isn't available on this model. Claude Opus 4.1 has only extended thinking, as do Claude Sonnet 4.5, Claude Opus 4, and Claude Sonnet 4, on platforms that still serve them. Extended thinking is the deprecated mode with thinking type `"enabled"` and a fixed `budget_tokens`.

Bruno can still get reasoning between tool calls. All four models interleave when the request sends the `interleaved-thinking-2025-05-14` beta, so he keeps his budget and adds that beta. He should also check Anthropic's Model deprecations page, which gives the status of these models.